# Hooks in Claude Code: guarantees inside the agentic loop

Claude Code works in an agentic loop. A session starts, prompts come in, tools get called, and the turn eventually ends. A hook is deterministic code attached to one fixed point in that loop, and it runs whenever that point is reached.

Hooks differ from written instructions in an important way. A line in a CLAUDE.md file, such as "always format after editing", is a request. It is usually followed, but it carries no guarantee, and on a long run that nobody is watching, "usually" is not enough. A rule that Claude must not skip belongs in a hook.

Around 30 hook events fire over the course of a Claude Code session, and the hooks reference lists every one. Three of them show how the position in the loop decides what a hook can do.

**PreToolUse** fires before a tool call. Since nothing has happened yet, it can block the call, which makes it the enforcement primitive among the events.

**PostToolUse** fires after a tool call succeeds. Auto-formatting and auto-linting usually go here, so the formatting rule above fits naturally as a PostToolUse hook. The timing also sets a limit: the tool has already run, so blocking cannot stop the call. The hook can still feed text back to Claude.

**Stop** fires when Claude wants to end its turn. A Stop hook can check a condition and, if the condition is not met, exit with code 2. That blocks the stop and tells Claude that it is not done yet. The matching event for a sub-agent that finishes is SubagentStop.